**Identity providers without a discovery document**

If the OAuth service behind a managed MCP server publishes no discovery document, the administrator gives Claude Desktop the endpoints directly. Two HTTPS addresses are needed together, one for authorization and one for tokens. In the Enterprise Admin Console they go into **Authorization URL** and **Token URL**, under the **Bring your own client** setting. When these fields seem to be missing, check whether **Authorization server** or **Tenant ID** is filled in, because setting either of those hides the pair.